The owner of a small bakery has three people interviewing candidates for a shift lead. Afterward they can't agree, because each asked different things and judged by different standards. Anthropic's small-business plugin for Claude, in the GitHub repository anthropics/knowledge-work-plugins, addresses this in its job-post-builder skill. The skill includes a reference file, `interview-guide-structure.md`, that covers how to build an interview guide and a scoring rubric. According to the reference, a good guide reduces bias, improves consistency, and makes debrief conversations sharper, because everyone evaluated the same things the same way. The debrief is the discussion interviewers hold after the interviews. The plugin's README notes that it assists with small business workflows but does not provide HR advice, and that the user should review all outputs before use.